# Design note: staff access to transcripts and review files in an EFS bucket

An S3 bucket for Enterprise Frontier Safeguards (EFS) on Claude Platform holds retained data alongside files that the customer's staff may need to open. Access for staff belongs in their own IAM policies, and the CloudFormation stack that built the bucket needs no change.

**Readers.** Transcripts sit under `transcripts/`. Review files sit under `review-cases/`, `review-responses/`, `review-summaries/` and `review-notices/`. A reader needs:

- `s3:GetObject` under those folders
- `s3:ListBucket`, narrowed to those folders with an `s3:prefix` condition
- `kms:Decrypt` on the bucket's key
- for earlier versions, `s3:GetObjectVersion` and `s3:ListBucketVersions` with the same limits

The folder limits matter because one key encrypts everything, retained data included. Readers therefore get no S3 grant on any other folder.

**Responders.** Someone who answers review cases also needs `s3:PutObject` on `review-responses/*`, with `kms:GenerateDataKey` and `kms:Decrypt` on the key. Responses are written with the bucket's default encryption, since Anthropic cannot read a response encrypted under a different KMS key. The roles that Anthropic assumes can read responses but cannot write, change or delete them.

**Role names.** A staff role called `anthropic-efs-reviewers` would be blocked. The bucket policy refuses IAM roles whose names start with `anthropic-efs-`, exempting only same-account roles with no path that start with `anthropic-efs-<RoleDigest value>-`, where `RoleDigest` is the stack's 20-character identifier. Staff roles keep that string out of both name and path.

**Shared accounts.** These narrow grants do not restrain powerful principals. A person in the account who can create IAM roles, or who holds wide S3 and KMS rights, can read transcripts, review files and file metadata, delete files and cut Anthropic off. CloudTrail data events for the bucket record each delete by a role, naming the role and its source identity, though lifecycle expiry does not appear in them.